**`Write(path)`, `NotebookEdit(path)` and `Glob(path)` permission rules in Claude Code**

Permission rules of the forms `Write(path)`, `NotebookEdit(path)` and `Glob(path)` began triggering a warning at startup in Claude Code 2.1.210, released July 14, 2026. The warning pointed to two other forms, which should be used in their place:

```
Edit(path)
Read(path)
```

In each form, the name is a Claude Code tool and `path` stands for the file path that the rule covers.